A weekly report generator that fires thousands of Claude API requests the moment it starts creates exactly the sharp increase in token usage that leads to 429 errors. Beginning slowly and distributing requests evenly is the way to avoid them. The mechanism involved is the ramp limit, a cap on the growth of an organization's token usage on a model. Work submitted through the Message Batches API isn't subject to it.